The review tool for a scooter-repair booking assistant on Claude Platform on AWS has one branch for "message missing," and it fires only on a 404. A teammate asks in code review whether that covers messages that were never stored.

It covers only part of them. On Claude Platform on AWS and Claude Models on Google Cloud (Anthropic managed), a message read (a Safety Cases API request to read a flagged message) has two possible outcomes when the message has no stored copy. It can return a 404 error, or it can return a response with no content.

In the second outcome, `details.content` is `null`, and `details.content_unavailable_reason.type` gives the reason, where `not_captured` means that no copy was stored. The tool needs to handle both paths. A 404 has other possible causes and can be temporary, so try again later. A response without content means investigating with your own logs.